**I thought Claude Code only brought an agent to the command line in 2026. Is that right?**

No, the year was 2025. In its April 29, 2026 article on Claude Cowork, Anthropic says that Claude Code put an agent in the command line in 2025. By Anthropic's account, developers then started handing off some of their most tedious and time-intensive workflows to it. The examples it gives are parsing through data, modernizing legacy systems, and shipping features across multi-service codebases, all done while connected to their most critical business systems. Anthropic contrasts this with a few years earlier, when using AI at work meant a chat window in which you asked a question and got an answer.